Two colleagues share an office and want opposite things from the Claude desktop app. Dana, a release engineer, wants a ping every time one of Claude's parallel tasks completes a step so she can look right away. Oleg has a background refactoring effort going and wants that effort to stop alerting him altogether.

Both are using Projects in Claude Code, in public beta on Pro, Max, Ultra, Team, and Enterprise plans, where Claude starts a thread for each task. The control they need is the same: **Notifications** in the project's sidebar menu. By default the desktop app notifies when Claude posts in the conversation, a thread hits an error, or a thread needs input, and not while the project is on screen. Dana uses the menu to add a notification each time a thread finishes a turn. Oleg uses it to turn notifications off for his project.